Food-truck owners get a one-page menu site from a developer's generator, which still sends a long passage of design advice written for an earlier Claude model. Its job was to prevent the generic look that users call "AI slop."

For earlier models, Anthropic recommended the lengthier snippet in its frontend-design skill. Claude Opus 4.8 needs less: it produces distinctive, creative front ends from more minimal guidance. The developer can try this short block instead:

```text
<frontend_aesthetics>
NEVER use generic AI-generated aesthetics like overused font families (Inter, Roboto, Arial, system fonts), cliched color schemes (particularly purple gradients on white or dark backgrounds), predictable layouts and component patterns, and cookie-cutter design that lacks context-specific character. Use unique fonts, cohesive colors and themes, and animations for effects and micro-interactions.
</frontend_aesthetics>
```

The block pairs well with the two methods for getting variety from Claude Opus 4.8, namely a concrete design spec or proposed visual directions that the owner picks from before the build.